# Reading a proxy log of Claude API span deliveries

The Claude API exports OpenTelemetry spans to a *destination*, an OTLP/HTTP endpoint that you register together with its authentication headers. The illustrative log below comes from a reverse proxy in front of such an endpoint. It is filtered on `User-Agent: Claude-Platform`, a header that the API puts on each delivery request.

| Row | `Content-Encoding` | Status returned |
| --- | --- | --- |
| 1 | `gzip` | `415` |
| 2 | none | `200` |
| 3 | none | `503` |
| 4 | none | `200` |
| 5 | none | `302` |

**Rows 1 and 2.** The API compresses its requests with gzip. This endpoint refused the compressed body, so the API immediately resent the same spans uncompressed. A `400`, `406` or `422` answer to a compressed request has the same effect as `415`.

**Rows 3 and 4.** The encoding column stays empty because, after such a refusal, the API usually skips compression for that destination for about a day. The `503` belongs to the retryable statuses (`408`, `429` and any `5xx`), so row 4 may be a later retry of row 3. The number of retries is limited.

**Row 5.** Any `3xx` redirect makes the API disable the destination, so expect deliveries to end here until someone fixes the URL and enables the destination again.

The log can't tell you whether the stored data is complete or unique. Delivery is at least once, so the same span can arrive twice, and the backend should remove duplicates by trace ID and span ID. Delivery is also best effort: a span can be lost before it is delivered, and the API has no way to send a lost span again.